**Q: Is it correct that `CLAUDE_CODE_PLUGIN_SEED_DIR` can point at more than one directory? And didn't the same Claude Code release do something about sessions hanging?**

Right on both counts, and the release is Claude Code 2.1.79. From that version on, `CLAUDE_CODE_PLUGIN_SEED_DIR` takes several seed directories joined by the platform's path delimiter: a colon (`:`) on Unix, a semicolon (`;`) on Windows. The hanging fix concerned the non-streaming API fallback, used when streaming fails. Version 2.1.79 put a 2-minute timeout on each attempt so that sessions would not hang indefinitely. Version 2.1.83 later raised the fallback timeout from 120s to 300s for local use.